**Design systems moved from standalone Claude Design**

Design systems that move from standalone Claude Design (claude.ai/design) into Artifacts may already be shared when they arrive. On Team and Enterprise plans, any published design system that wasn't private in standalone Claude Design ends up shared with everyone in the organization. When the organization's default design system moves, it also becomes the Artifacts default, unless a default has already been set in Artifacts.